**First commands of a scripted setup**

Chen maintains CI for an e-commerce team and wants Claude Code configured in the pipeline without interactive prompts. The team's Google Cloud project has never been used with Claude, and he needs to know where to begin.

Manual setup fits this case: it configures Claude Code for Google Cloud's Agent Platform, formerly Vertex AI, through environment variables instead of the login wizard. Step one is enabling the Agent Platform API in the GCP project, using two `gcloud` commands in order:

```bash
# Set your project ID
gcloud config set project YOUR-PROJECT-ID

# Enable Agent Platform API
gcloud services enable aiplatform.googleapis.com
```

Chen replaces `YOUR-PROJECT-ID` with his actual GCP project ID, and he uses the same ID again in the later configuration step. Requesting access to Claude models comes next.